**Q: A colleague told me that the Claude Code variable for turning off nonessential traffic also stops release notes from being fetched. True? And does telemetry export work through a proxy?**

Your colleague is right. Claude Code 2.0.17 changed `CLAUDE_CODE_DISABLE_NONESSENTIAL_TRAFFIC` so that it disables the fetching of release notes too.

On the proxy question, the same release added OTEL (OpenTelemetry) support for two proxy variables, `HTTP_PROXY` and `HTTPS_PROXY`. Anthropic's changelog lists both network-related changes under 2.0.17, the version that also added Haiku 4.5 to the model selector and introduced the Explore subagent for searching a codebase.